To use fast mode with Claude Fable 5.2 on Google Cloud, in the Global, US, or EU region, a Claude Code user needs a recent enough installation, and an older one has to be updated first. Anthropic's changelog stated the minimum when it announced the support on November 10, 2026: the version must be Claude Code 2.1.322 or later.